**Claude Haiku 4.5 under the advisor nudge**

Claude Haiku 4.5 is the executor model that gained from the advisor nudge in Anthropic's testing. The nudge is a short user message reminding the executor to call a stronger advisor model through the beta advisor tool on the Messages API. With it, task pass rates on Claude Haiku 4.5 rose by roughly 7 percentage points. The model also complied almost every time: when the nudge was delivered at turn 2, it called the advisor immediately in 98 percent of nudged attempts.